**Q: Is there a way to edit video or podcasts from inside Claude?**

Yes, Descript has a plugin in the Claude marketplace for this. Its listing is at claude.com/marketplace/plugins/descript and has an "Add to Claude" button. The tagline reads "Transcribe, edit, clean up, and clip videos and podcasts," and the listing calls Descript "a video and podcast editor you direct from Claude." In practice, you tell Claude what you want done to a recording, and Descript carries out the edit.